**I love flow fields and particle trails. Which of the example philosophies in Anthropic's algorithmic-art skill work that way, and how do they differ?**

Two of the examples in the `algorithmic-art` skill (`anthropics/skills`) fit. "Organic Turbulence", described as chaos constrained by natural law, uses flow fields driven by layered Perlin noise. Thousands of particles follow vector forces, and their trails accumulate into organic density maps. Multiple noise octaves create turbulent regions and calm zones, and color emerges from velocity and density.

"Field Dynamics" is about invisible forces made visible through their effects on matter. Its vector fields are built from mathematical functions or noise. Particles are born at edges, flow along field lines, and die when they reach equilibrium or boundaries, and the visualization shows only their traces.